**Comparison: `apple-ads` and `chatgpt-ads` in OG Ads Manager**

Apple Ads and ChatGPT Ads are two of the ad platforms that the OG Ads Manager plugin, listed in the Claude marketplace, can report on and manage from Claude. The other seven are Google Ads, Meta Ads, Microsoft Advertising, TikTok Ads, LinkedIn Ads, Snapchat Ads and Reddit Ads. The plugin's listing describes a component for Apple Ads and another for ChatGPT Ads, and both work with Opus Growth. The table sets items from the two descriptions side by side.

| Aspect | `apple-ads` | `chatgpt-ads` |
|---|---|---|
| Platform | Apple Ads | ChatGPT Ads |
| Other name | Formerly Apple Search Ads | OpenAI Ads |
| Accounts | Ad accounts | Connecting an ad account |
| Campaign structure | App Store and Apple Maps campaigns, ad groups | Campaigns, ad groups |
| Ads | Ads and creatives | Chat card ads |
| Further items | Keywords and negative keywords | Context hints, bids, spend limits, conversion pixels and events, insights |

Campaigns and ad groups appear in both descriptions. Keywords and negative keywords belong to the Apple Ads description, whereas context hints and chat card ads belong to the ChatGPT Ads one.

One rule from the listing holds for both platforms. Any change to an ad account comes back as a preview and takes effect only once the user has confirmed it, and the same is true of changes to a website or to public content. Data reads, support reports and connection links need no preview.